**Q: My understanding is that `debug-model` in anthropics/financial-services goes beyond formula errors and also checks things like whether cash ties out. Correct?**

Yes. The audit that the `debug-model` command requests from Claude includes what the command calls "the full model-integrity checks," and it lists four of them: BS balance (whether the balance sheet balances), cash tie-out, roll-forwards and model-type-specific bugs. These are part of the same audit that looks for broken formulas, balance sheet imbalances, hardcoded overrides, circular references and logic errors. The command, which lives in the financial-analysis vertical plugin of Anthropic's Claude for Financial Services repository, has Claude load the `audit-xls` skill with scope **model** to carry out the audit.